**I administer our Claude Code settings. If I put a URL in `deniedMcpServers`, does that block every connector at that URL in cloud sessions too?**

Only under a condition. Claude Code 2.1.318 widened what URL entries in `deniedMcpServers` block. They now also block Anthropic-provided servers whose upstream URL matches the entry. They also block connectors in cloud sessions and on self-hosted runners, but only where the session is given the connector's own URL. When the session is not given that URL, you have to deny the connector by name instead. A URL entry alone therefore should not be treated as covering every connector.